Counting matches comes before editing. If `TODO` occurs on lines 2, 7 and 11 of a memory file and Claude asks to replace it, the application should edit none of them and name the lines:

```text
No replacement was performed. Multiple occurrences of old_str `TODO` in lines: 2, 7, 11. Please ensure it is unique
```

If the word occurs nowhere in `/memories/tasks.txt`, the recommended answer changes:

```text
No replacement was performed, old_str `TODO` did not appear verbatim in /memories/tasks.txt.
```

Both replies come from the handler for `str_replace` in the Claude API memory tool, where `old_str` holds the text being searched for.